**Registering Claude API workloads as cluster resources**

A platform team would rather describe its SPIRE registrations as resources in the cluster than invoke `spire-server entry create` for each service that calls the Claude API. The registrations themselves remain necessary, since each workload needs an entry mapping its selectors to a SPIFFE ID. Provided the cluster is running spire-controller-manager, the team can declare those entries with a custom resource named `ClusterSPIFFEID`.